The Compliance page of the Claude Console, at platform.claude.com/data-controls/compliance, holds the **Compliance API** toggle. Look at it while setting up Enterprise Frontier Safeguards (EFS), a beta feature, on Claude Models on Google Cloud (Anthropic managed). The toggle should already be on when the EFS workspace receives its first request, and it should stay on afterward. Any request sent while it's off might not have a Transcript, and turning the API on later might not change that. Opening the page in another tab lets you check without leaving an unsaved workspace configuration.